**Who retries when a fallback credit is rejected in the sandbox?**

We have a mix in our `limited` cloud sandboxes on Claude Managed Agents (beta): some jobs run Claude Code, some use the Claude Agent SDK, and a few call the Messages API directly. Which of them recover from the fallback credit 400 unaided?

**Answer:** The Claude Code and Claude Agent SDK jobs do. When a request from a `limited` sandbox gets the 400 that includes `cannot be redeemed from a sandbox with restricted network access; retry without it`, both tools retry without the credit automatically. For the jobs that call the Messages API directly, move the call out of the sandbox, or retry the request without the fallback credit after the 400 arrives.